# Reading the tool list of the Shopify plugin for Claude

The marketplace listing for the Shopify plugin for Claude names 24 tools, which span products, collections, orders, customers, inventory, discounts, analytics, images, shop information and GraphQL. The names follow two spelling conventions: 18 use hyphens and six use underscores. Knowing which is which helps in writing them exactly.

**The GraphQL group.** Four of the six underscore names belong to the GraphQL tools, which close the list:

```
graphql_schema
graphql_query
graphql_mutation
validate_graphql_codeblocks
```

Three of these begin with `graphql_`, and the fourth begins with the verb `validate`. The remaining two underscore names are the search tools, `search_products` and `search_collections`.

**The collection group.** Collections show both conventions within one family. Alongside the underscored `search_collections` stand four hyphenated names:

```
get-collection
create-collection
update-collection
add-to-collection
```

That makes five collection tools in total, one more than the GraphQL group has.

**The shop group.** Two tools are named for the shop itself, and both are hyphenated:

```
get-shop-info
switch-shop
```

These three groups account for 11 of the 24 tools: four for GraphQL, five for collections and two at the shop level. The other 13 concern products, images, orders, customers, inventory, discounts and analytics.